An engineering firm builds an internal assistant for drafting bridge inspection reports on Claude Platform on AWS. It intends to use its own storage bucket and have its own staff look at flagged activity instead of Anthropic's reviewers. The developer wonders what unlocks that choice and who can make it.

The unlocking step is accepting the terms of Enterprise Frontier Safeguards (EFS), a beta program. Accepting them enables an Organization Admin to turn off Anthropic Human Review. The terms are accepted on the **Programs** page in the Claude Console, or in the Verification Portal.

This matters for the firm's bucket. Customer-owned storage needs Anthropic Human Review off, which means that people at the firm must review Safety Cases themselves. The firm therefore needs an Organization Admin for the change and its own reviewers afterward.